**Q: URL for the customer-managed key settings? Console or claude.ai?**

That depends on which product you are setting up customer-managed encryption keys (CMEK) for.

- **Claude Platform:** use the Claude Console. The **Encryption keys** section is on the Data retention page, at https://platform.claude.com/data-controls/retention#encryption-keys.
- **Claude Enterprise:** use claude.ai. Under **Organization settings**, open **Data and privacy** at https://claude.ai/admin-settings/data-privacy-controls and find **Encryption keys**.

In both places, **Add key** starts the process for an AWS KMS key. You need to be an Organization Admin on Claude Platform, or an Owner or Primary Owner on Claude Enterprise. On Claude Enterprise, adding the key can't be undone.